**Q: Max size of one batch in the Claude Message Batches API?**

One batch can hold up to 100,000 requests or 256 MB. The Message Batches API takes a group of Messages API requests and processes them asynchronously, and these limits apply to each batch that you create.

Check both numbers before submitting. A job made of short prompts is constrained mainly by the 100,000-request count, while a job with large requests can reach 256 MB with far fewer of them. As an example, 250,000 small requests can't go into a single batch, so you would split them across at least three. In the Java SDK, that means at least three calls to `client.messages().batches().create(...)`.